**Can Claude do anything visual with my files, like charts or watermarks, or is it limited to text and tables?**

Claude's file creation feature handles several kinds of visuals. It can create a GIF, such as a graph of revenue growth based on your Excel file, and put it into your presentation. It can batch add images to a range of file types, so you can upload slides and get watermarked versions back to send to clients. It can also plot graphs with matplotlib. Try a prompt like this:

```
Plot monthly revenue for Q3 2024 using matplotlib. add a trend line and highlight the highest month.
```